An owner of a Claude Enterprise organization can be signed out everywhere, and so can a `membership_admin` or someone whose custom role permits managing owners. There are two routes, and neither works on the primary owner. On the Members page, another owner or the primary owner uses **Sign out everywhere**. Programmatically, the beta Admin API request `POST /v1/organizations/users/{user_id}/sign_out` does it with a key that doesn't stop working when the person who created it takes another role or departs. That key must carry the `write:members` scope.